**Q: I pasted in `ClaudeOrchestratorAbsent` for our Claude Code self-hosted setup. Five minutes later it fired and it won't clear, though the orchestrator is healthy. What did I miss?**

Look at the matcher and at which server loaded the rule. The sample expression is:

```yaml
expr: absent(claude_code_self_hosted_orchestrator_connected{namespace="claude-runners"})
```

Replace `claude-runners` with the orchestrator's namespace, and copy the alert for each further namespace that runs an orchestrator. If your targets have no `namespace` label, remove the matcher, or the alert fires after 5 minutes and stays on. The same happens on a Prometheus server that doesn't scrape the orchestrator, so leave the alert out of that server's rule files.

The alert is for on-demand runners, which the orchestrator starts as sessions queue. Self-hosted environments are a public beta on Team and Enterprise plans.